**Q: So I asked Claude to find a meeting we had about a project using the Zoom MCP semantic search, and it turned up nothing useful. I know the meeting happened! What's going on?**

The Zoom plugin's troubleshooting guide lists four common causes for empty or unhelpful semantic search on the Zoom MCP server. AI Companion features may not have been enabled for those meetings, the query may be too narrow, the date window may be too narrow, or the meeting may simply be easier to locate through the `recordings_list` tool.

Each has a matching fix. Enable Smart Recording and Meeting Summary, widen the `from` and `to` dates, and try shorter search terms. You can also fall back to `recordings_list` to find the meeting.